Before adding fifty instruction folders to an agent, a game studio's tools programmer wants to estimate how much context they will consume. Anthropic's January 22, 2026 article on Agent Skills gives approximate token costs for the three levels of progressive disclosure, the scheme by which a skill's contents load in stages.

Metadata, meaning the name and description, loads at startup and costs about 100 tokens per skill, so fifty skills come to roughly 5,000 tokens. Instructions, the body of SKILL.md, load when the skill is triggered and cost under 5k tokens. Resources and code, which cover reference files, scripts, and templates, load as needed and cost nothing until accessed. Scripts return only their output.